Access Transparency offers no coverage for the requests that a customer sends to Claude Models on Google Cloud (Google managed). The limit is relevant to anyone setting up Enterprise Frontier Safeguards (EFS), which is in beta on Google Cloud's Agent Platform and keeps encrypted copies of covered prompts and responses in the customer's Cloud Storage buckets. Those customers should not count on Access Transparency for such requests.